Jonas compares code-review output between runs, and his comparison is meaningless if a run finishes on a different model than it began with. He would prefer an error to a substitution.

When Google Cloud's Agent Platform (formerly Vertex AI) rejects a session's model as unavailable in the project or region, Claude Code can switch the session to another model. One environment variable makes rejected requests fail instead:

```bash
export CLAUDE_CODE_DISABLE_MODEL_ACCESS_FALLBACK=1
```

The variable is not enough if Jonas has also configured a fallback model chain, meaning his own choice of models to move to. Claude Code still goes to that fallback with the variable set. To get a plain failure, he sets the variable and also removes the chain.